**Cancel as the fallback on the terms step**

**Cancel** in the Verification Portal is the button to click when a Claude Platform company wants to pass on the Enterprise Frontier Safeguards (EFS, beta) terms and **Finish without terms** isn't there. When **Finish without terms** does appear, that is the one to use. The two behave alike in what they retain: the use that the company marked for each organization is kept. Neither button creates a new organization, and the terms can be accepted at a later time.